On Monday morning, a ski resort's snow-report writer stops publishing. Its code has not changed, yet every call to the Claude API's Messages API comes back as an HTTP 404 with the error type `not_found_error`. The developer checks the model ID for typos and finds none.

The model named in the request has reached the Retired stage of Anthropic's model lifecycle. Retired means the model is no longer available for use, so requests to it fail, and on the Claude API the Messages API reports that failure as a 404 `not_found_error`. To fix it, the developer looks the ID up at platform.claude.com/docs/en/about-claude/model-deprecations, confirms that its state is Retired, and changes the request to name the recommended replacement or another Active model.